# Decision guide: where to look when a Claude Code plugin component fails

Claude Code reports plugin failures in several places, and the right one depends on the component.

| What is failing | Where to look | What you see |
|---|---|---|
| A bundled MCP server never connects | `/mcp` in the session | The server's status, listed as connected when healthy |
| You need the MCP server's startup error | The debug log | The error the server printed while starting |
| A code intelligence plugin's language server doesn't start | **Errors** tab in `/plugin` | A reason such as `Executable not found in $PATH: "<binary>"` |
| The same language server failure | The debug log | `LSP server <name> failed to start: <reason>` |
| A commands, skills, agents or hooks directory is missing | **Errors** tab in `/plugin` | A message such as `commands path not found: <absolute path>` |

**Use `/mcp` first for an MCP server.** It tells you whether the server is connected before you read any log.

**Use the debug log for an MCP server's own error text.** Run `claude --debug`, then open `~/.claude/debug/<session-id>.txt`. Watching the terminal won't help, because `--debug` doesn't print to it.

**Use the Errors tab for language servers and component paths.** A path error comes with the guidance `Check that the path in your manifest or marketplace config is correct`. Claude Code resolved the path from `plugin.json` or the marketplace entry against the plugin root and found nothing. Compare the absolute path shown with what exists on disk, correct the path or create the directory, and run `/reload-plugins`.